**What can a chat inside a Cowork project reach?**

*I figured only tasks could touch files or the web. Is a project chat limited to what I paste in?*

It can do more when your organization deploys Claude Desktop with its own model provider. A chat in a Cowork project can then read the files in the project's folders. Select a file that Claude read, and it opens beside the chat.

Web access needs one more condition. If your organization has also turned on the project coordinator, Claude can search the web, open web pages and use your organization's connectors in the project's own chat. The same settings apply there as in a task.